**`promptCacheTtl` and `precomputeCompactionEnabled`**

`promptCacheTtl` is the Claude Code setting that chooses the prompt cache lifetime for the main conversation. `precomputeCompactionEnabled` is a separate key that can stop Claude Code from writing the compaction summary in the background before the context fills up. Either key can go in any settings file: user (`~/.claude/settings.json`), project (`.claude/settings.json`), local (`.claude/settings.local.json`) or the managed settings an organization deploys.